A wedding-planning app runs two agents on Claude Managed Agents (beta). One checks availability at a single partner florist. The other researches whatever caterer, band or venue a couple types in. The developer wants one rule for how much internet each should get.

The rule is whether the destinations are known beforehand. A cloud environment, the sandbox configuration that sessions run in, has a `networking` setting with a mode. The florist agent's host can be written down today, so its environment uses `limited` networking with that host in `allowed_hosts`, which lowers the risk. The research agent's sites depend on what couples ask tomorrow, and this is the one case `unrestricted` is meant for: an agent that must reach sites nobody can list in advance. That environment should hold no secrets or sensitive files, and its agent should get only the credentials the task needs.